**Why the Compose recipe is for evaluation**

A hardened Claude Code self-hosted runner, the process executing cloud sessions on your infrastructure, should start on a fresh filesystem. The Docker Compose recipe doesn't deliver that: after a crash, or after the runner exits normally from its graceful shutdown, the same container comes back with everything in its writable layer still present. This behavior comes from the Docker restart policy the recipe sets:

```yaml
    restart: always
```

A production deployment should instead create a new container for each run, either directly or through an orchestrator that does so. The self-hosted environments feature is in public beta, on Team and Enterprise plans.